**Findings instead of a running commentary**

An orchestrator collecting results from many parallel agents needs checked conclusions, not a story of what each agent did. Anthropic's Python orchestration mode example for the Claude API asks for that up front. Each worker is told that it is one member of a larger fan-out with a single subtask, that it should confirm facts using bash instead of guessing, and that its last act is calling the custom tool `report_findings` exactly once. The closing instruction reads "Return findings, not narration." This text lives in the variable `subagent_system`, passed as `system=subagent_system`.